**Sending errors, failed tests and merge conflicts to Claude Code from VS Code**

An error, a warning or a failed test in VS Code can be placed in Claude Code's chat box directly since version 2.1.331. Errors and warnings offer this as a quick fix, while failed tests offer it in the test peek and Test Results view; the action is labeled "Fix with Claude Code". For conflicted files, that release put a second action in the editor title and in Source Control's Merge Changes group, named "Resolve Merge Conflicts".